**Error code 2 from a background thread in the Zoom Video SDK on Linux**

Error code 2, `ZoomVideoSDKErrors_Internal_Error`, is what a Linux app gets back when it invokes Zoom Video SDK methods from a background thread such as a `std::thread`. Fetching the command channel with `getCmdChannel()` and sending a message with `sendCommand()` are both affected, as is any other SDK call. The partner-built Zoom plugin in Anthropic's knowledge-work-plugins repository documents the requirement behind it: SDK calls belong on the GLib main thread.